**Our log shows a published artifact as deleted, yet it's available again. How can that be, and is there a record?**

Anthropic may have restored it. The Compliance API activity feed (`GET /v1/compliance/activities`) has a type for this case, `claude_published_artifact_restored`. It records that a published artifact which Anthropic had unpublished was made available again by Anthropic, and it reverses any `claude_published_artifact_deleted` activity recorded for that artifact.

The activity identifies the artifact with `claude_published_artifact_id`. If you track artifact status from the feed, a deletion record is therefore not always the last word: check for a restore carrying your artifact's ID. This type covers only artifacts that Anthropic unpublished and Anthropic brought back.